**Decision guide: which check fits your question about a Claude legal summary?**

Several evaluation methods apply to legal summaries generated with the Claude API. Each one answers a particular question. A reference summary, used by some of them, is an expert-written summary of the same document.

*Does the summary use the same phrases and legal terminology as the reference?* Choose BLEU. This metric, borrowed from machine translation, scores the precision of n-gram (short word sequence) matches against reference summaries. Similar phrasing and terms raise the score.

*Does the summary mean the same thing as the reference, even in other words?* Choose contextual embedding similarity. You turn both the generated summary and the reference into embeddings, which are vector representations of text, and calculate how similar the vectors are. Cosine similarity is a frequent choice for that calculation. A higher result suggests that the summary captured the reference's meaning and context although the exact wording differs.

*Does the summary meet criteria that your team has written down?* Choose LLM-based grading. An LLM such as Claude evaluates each summary against a scoring rubric, and you shape the rubric to your needs. Accuracy, completeness and coherence are typical factors.

*Would a legal expert accept the summary?* Choose human evaluation. The experts who write reference summaries can also judge generated ones. Their review is costly and slow at scale, so teams often apply it to a few summaries as a validation step ahead of the production launch.

Take a summary that paraphrases a reference accurately. BLEU rewards shared phrases, while embedding similarity can credit the shared meaning, so the second method addresses this case more directly.